**Claude refused a request and no fallback ran, even though I set `fallbacks: "default"`. The request only had the wait tool in it. What happened?**

The wait tool is the likely explanation. When a Messages API request includes the wait tool, a running result, or a late result of an async tool call, `fallbacks: "default"` makes the API skip any fallback model that doesn't support async tools. If skipping those models leaves none for the category of the refusal, there is nothing to fall back to, and the refusal stands as the response. Merely declaring the wait tool counts, so the filter applies even before any call has gone async. Your application should be ready to handle a refusal on these requests.